**Prerequisites for Claude's AWS Serverless plugin?**

There are two, according to the plugin's Claude marketplace listing. You need AWS CLI credentials, and you need SAM CLI installed. The listing states both as requirements of the AWS Serverless plugin as a whole, without an exception for particular tooling. The SAM CLI requirement therefore stands even though the plugin defaults to TypeScript and CDK rather than SAM. Get both set up before you ask Claude to build, deploy, test or debug a serverless application on AWS from your editor.